32kHz, 16-bit PCM is the raw audio format that a Zoom Meeting SDK bot on Linux/Docker passes to AssemblyAI, the transcription service, after a meeting has started. Getting from meeting start to saved text takes three steps: obtaining an OBF token (for joining external meetings) via the Zoom REST API, calling StartRawRecording, and storing the transcript. This flow is the architecture shown in the partner-built Zoom plugin's "Transcription Bot (Linux)" guide for Claude.